**`max_iterations`, `maxIterations`, `MaxIterations`: one setting**

These names all refer to the optional iteration cap of the tool runner, the beta helper in Anthropic's SDKs that runs tools for Claude in a loop. When the cap is set, the runner stops on reaching it, even if Claude hasn't yet returned a message without a tool use. The base name is `max_iterations`, and four SDKs write it differently:

| SDK | Spelling |
|---|---|
| C# | `maxIterations` |
| PHP | `maxIterations` |
| Java | `.maxIterations()` |
| Go | `MaxIterations` |